Finishing the link in Anthropic's Verification Portal sometimes leaves a message to send. Your Anthropic account team needs to hear from you exactly which cloud accounts or projects are now linked. This notification comes after you have clicked **Verify** and **Done**, and it applies when the purpose of linking is to send user profile IDs.